**Q: Before uploading a textbook photo I usually crop it down to the paragraph I care about, because I figure the tiny captions won't be readable anyway. Should I do that for Claude too?**

You can skip the cropping with Claude Opus 5.5. It reliably reads the small text and diagram labels in a photographed or scanned textbook spread, so the full spread works as an attachment. A teacher adapting a plate tectonics lesson in Claude Cowork, for example, can attach one image of two facing pages, diagram and sidebar included, and Opus 5.5 builds the materials from it. Use the prompt to say what you want made from the page instead of trimming the image to that section.